**Validation results reported for math-olympiad**

math-olympiad, the competition math plugin for Claude Code in Anthropic's `claude-plugins-official` marketplace, has a README that reports three validation figures. It states that 17 of 18 problems from the 2025 IMO (International Mathematical Olympiad) and Putnam were solved, that there were 0 false positives, and that 2 novel proofs were found. These numbers are the README's own claims about the plugin.